`managed-only` is a value of Claude Code's **Project instructions** setting (in `/config`, v2.1.277 or later). With it, only the organization's managed `CLAUDE.md` and auto memory, the notes Claude writes for itself, load at launch. Project, local, and user `CLAUDE.md` files, `.claude/rules/` files, and every `AGENTS.md` are excluded. The exclusion isn't total, though: a subdirectory's `CLAUDE.md` and `.claude/rules/` files, along with path-scoped rules, still load on demand.